The team behind a recipe assistant wants footnotes under each answer that show which cookbook passage supports it. They already send passages to the Claude API as `search_result` blocks, the content type for a developer's own retrieved text, with citations enabled. Their Go code prints only the `Text` field, though, so no footnotes appear, and someone proposes a regular expression to hunt for quotations.

No pattern matching is needed. In the Anthropic Go SDK, cited text comes back on the `Citations` field of each `TextBlock` in the response. The field belongs to the individual block, so the code reads it while looping over `response.Content`, where `response` is the result of `client.Messages.New`:

```go
for _, block := range response.Content {
    switch variant := block.AsAny().(type) {
    case anthropic.TextBlock:
        fmt.Println(variant.Text)
        fmt.Println(variant.Citations)
    }
}
```

Each piece of answer text can then be displayed next to its own citations.